**`Target` in the browser member tables**

`Target` is the type name that the member tool tables of Claude's browser use tool (`browser_toolset_20260801`, in the Messages API) give to a parameter accepting either of two location shapes. The first, `RefTarget`, names an element by a reference that `read_page` or `find` returned. The second, `CoordinateTarget`, names a point by integer `x` and `y` values in viewport pixels. The `type` field distinguishes them:

```json
{ "type": "ref", "ref": "ref_2" }
```

```json
{ "type": "coordinate", "x": 310, "y": 145 }
```